What happens in the first moments after someone tags the bot? Tomás, a site reliability engineer reviewing a colleague's chat integration, wants to know whether the team's server does the agent's work itself or hands it off.

In the Slack × Claude Managed Agents quickstart (`managed-agents/slack` in anthropics/claude-quickstarts), the server hands it off. A Slack @mention hits the `/slack/events` route. That route calls `sessions.create`, attaching routing metadata (`slack_channel` and `slack_thread_ts`) to the new server-side session, and returns 204:

```
Slack @mention ──▶ /slack/events ──▶ sessions.create (+ metadata) ──▶ 204
```

Claude then runs to idle on Anthropic infrastructure, since Managed Agents are agents that Anthropic runs for you. The answer reaches Slack later through a separate route, `/managed-agents/webhook`, once the `session.status_idled` event arrives. Tomás can therefore treat the 204 as the end of the inbound half of the flow.